**Q: I just started on a Go admin tool for our Anthropic organization. Where do invites live in the SDK, and what can I do with them?**

In the Anthropic Go SDK (anthropic-sdk-go), organization invites sit under the beta service `client.Beta.Organization.Invites`. It has four methods, and each maps to a path under `/v1/organizations/invites`:

- `New` creates an invite: POST /v1/organizations/invites
- `Get` retrieves one invite: GET /v1/organizations/invites/{invite_id}
- `List` returns a page of invites: GET /v1/organizations/invites
- `Delete` deletes an invite: DELETE /v1/organizations/invites/{invite_id}

Every method takes a `context.Context` first and returns a result pointer and an `error`. Remember to include `Beta` in the chain when you call this service.